Estimating what a Claude API workload will cost can take more than base input and output prices. Batch API requests are discounted, and prompt caching has its own rates, with the price of a cache read differing from model to model. The complete price list, with batch discounts and caching rates included, is kept on the Claude Platform page titled Pricing: https://platform.claude.com/docs/en/about-claude/pricing.